The `aia-generation` skill in Anthropic's claude-for-legal repository gives an example of how a stale regulatory footprint, the saved list of regimes that apply to a company, can fail. The footprint lists the EU AI Act, GDPR and NYC Local Law 144, while the use case is a hiring system being deployed into Illinois and Colorado. With no entry for either state, iterating over the list silently misses Illinois AIVIA, the Colorado AI Act deployer obligations, and the BIPA implications of any biometric component. The skill's instruction for this case is to re-derive the regimes.